# Before and after: rewriting a subagent's answer as `report_findings` input

In Anthropic's Python orchestration mode example for the Claude API, a main agent on `claude-opus-5-6` sends subtasks to parallel subagents. Each subagent has a custom tool, `report_findings`, whose purpose is to bring results back as structured JSON instead of prose. The file names and findings below are invented for illustration.

**Before**

> I looked through the cache code and eviction seems pretty broken. It's critical. More to come.

Measured against the tool definition, this has four faults:

- It offers no verification. Every finding requires `evidence`, meaning the file, line or command output that confirmed it, alongside a one-sentence `claim` and a `severity`.
- "Critical" is outside the allowed values, since `severity` has `"enum": ["high", "medium", "low", "info"]`.
- It lacks the two required top-level keys, `summary` (two or three sentences of synthesis) and `findings` (an array of objects).
- "More to come" assumes a later report. The tool description says to call it exactly once, after the investigation is finished, and the call ends the subagent's task.

**After**

```json
{
  "summary": "Eviction is defined but never triggered. Reads and writes behave as intended.",
  "findings": [
    {
      "claim": "evict() has no callers, so the cache grows without limit.",
      "evidence": "grep -rn 'evict(' src/ returns only the definition at src/cache.py line 58",
      "severity": "high"
    }
  ]
}
```

The rewritten form suits the quality patterns listed in the description of `Workflow`, the fan-out tool. Under adversarial verification, a second wave of agents checks first-wave findings against their source material, and here a checker has a command to rerun. A completeness critic is one agent that hunts for what the others missed. Multiphase sequencing runs understand, design, implement and review as separate workflow calls, with results such as this one read between phases.